**`BetaGoogleManagedProjectRetiredBucket`**

`BetaGoogleManagedProjectRetiredBucket` is an object in the Claude API's beta Data Controls API for Google-managed projects. It describes a Cloud Storage bucket that a region has retired. Retirement comes with a condition for the customer: until the `expires_at` time, the bucket and Anthropic's access to it are to be kept as they were when the bucket passed verification.